A quality lead doubts that leaderboard scores predict whether her colleagues will accept an AI agent's work. Pendo tested its Claude-powered agent for Novus differently. Instead of running synthetic benchmarks, it had actual product managers go through the results line by line and say yes or no. Against that standard, Pendo reported a 90%+ success rate. Zain Lakhani, Pendo's Chief AI Officer, called this a much harder bar than a benchmark score, because these are the same people who would reject the output in production. He added that "even the naysayer PMs couldn't tell if it was a human that did it or the agent." Lakhani said these evaluation results made the decision to use Claude Managed Agents clear.